**Q: My coworker says the Anthropic Console is only useful once you already have a prompt written, because it can't produce one from scratch. True?**

No. The Anthropic Console can automatically generate prompts. You describe what you want to achieve, and Claude writes the prompt for you. Anthropic says Claude applies prompt engineering techniques in doing so, naming chain-of-thought reasoning as one example, to create what it calls "an effective, precise, and reliable prompt." The starting input is a description of your goal. For prompts that already exist, the Console has a separate feature that refines them automatically.